# The Data Layer Under Cox Communications' Sales and Marketing Agents

Cox Communications, the largest private broadband provider in the United States, built a family of Claude-based marketing and sales agents called "ami" with its partner Accenture. Anthropic's case study of June 29, 2026 says these agents were only as good as the data beneath them, so the team rebuilt that layer as well.

**The Cube.** The rebuilt layer is an AI-curated data architecture with six layers, which Cox calls The Cube. Its lower layers reference the classic machine learning the company already has and add new signals and feature stores. Claude enters higher up. Eric Pace, Head of AI at Cox, described the upper layers as "where we inject Claude models behind the scenes to drive insights or intelligence that we couldn't get before."

**Lead validation.** The first problem Cox tackled on this foundation was its sales lead lists, which were unreliable and expensive to build. A validation pipeline now has Claude research and verify each lead, so that messy lists become clean, usable records. Cox's reported results were an 86% drop in the cost to validate and enrich a lead, accuracy that climbed from 18% to 97%, and processing time of under a minute per lead.

**Model selection.** Cox holds costs down by assigning Claude models according to the job. Haiku handles retrieval and summarization, Opus takes the heaviest reasoning, and Sonnet covers the work in between.

**Shared context.** Every agent in the "ami" suite works from the same knowledge base. The agents reach Cox's tools through the Model Context Protocol (MCP).